Owen, a lab technician, gets back a reply that begins "Let me check the files" and goes no further. He can't tell whether the agent finished.

His chat runs through the Managed Agents MCP server quickstart (TypeScript, anthropics/claude-quickstarts), whose `wait_for_idle` tool returns a `status` with the `reply`. Only `"idle"` means the agent ended its turn, and `timeout` means it is still running. The remaining values mark a turn that stopped early:

- `requires_action`: parked on a tool approval or custom tool result that this server has no way to supply.
- `retries_exhausted`: it gave up.
- `budget_reached`: it hit its cap.
- `refusal`: its response was refused, for example by a safety classifier.
- `terminated`: the session is gone.

In each of those five, `reply` may hold a half-finished preamble like Owen's, so he checks `status` before treating the text as an answer.